List Organization Rate Limits, the Claude API's beta `GET /v1/organizations/rate_limits` endpoint, has its own URL on Google Cloud (Anthropic managed). The host is `claude.googleapis.com`, and the endpoint path follows the prefix `/v1/projects/$ANTHROPIC_GOOGLE_CLOUD_PROJECT/locations/global/claudeOrganization/invoke`. Authentication uses a bearer token printed by `gcloud auth application-default print-access-token`. The call returns the Messages API rate limits of the organization.

```bash
curl https://claude.googleapis.com/v1/projects/$ANTHROPIC_GOOGLE_CLOUD_PROJECT/locations/global/claudeOrganization/invoke/v1/organizations/rate_limits \
    -H 'anthropic-version: 2026-10-21' \
    -H "Authorization: Bearer $(gcloud auth application-default print-access-token)"
```